A user of Anthropic's litigation-legal plugin may have a completed practice profile at `~/.claude/plugins/cache/claude-for-legal/litigation-legal/*/CLAUDE.md`, the old cache path, and nothing at the config path:

```
~/.claude/plugins/config/claude-for-legal/litigation-legal/CLAUDE.md
```

In that case, provided the old file is populated and free of `[PLACEHOLDER]` markers, Claude is instructed to copy it to the config location and display what moved. This migration is one of the steps of the `cold-start-interview` skill in the anthropics/claude-for-legal repository on GitHub.